The WWW-Authenticate header is an HTTP response header that a Model Context Protocol (MCP) server can send with a 401 Unauthorized response to tell the client where its OAuth 2.0 protected resource metadata is located, using the `resource_metadata` parameter. The MCP spec already included this header before SEP-985 (created 2025-07-16), and that proposal retained support for it instead of replacing it. SEP-985 is a Final, historical record; the current MCP specification is authoritative.